Amara, a research software engineer, suspects one add-on is interfering with her Claude Code work. She wants to switch it off for a while, check its settings, and perhaps delete it.

Each action has a command in an interactive terminal session:

```text
/plugin disable formatter
/plugin enable formatter
/plugin configure formatter
/plugin uninstall formatter
```

`disable` and `enable` open the plugin on the **Installed** or **Built-in** tab and change its state. `configure` (alias `config`) opens the plugin's `userConfig` dialog, or reports that the plugin declares none. `uninstall` opens the **Installed** tab at the plugin and uninstalls it. The argument can be `name` or `name@marketplace`.

Should she run `disable`, `uninstall` or `configure` on a plugin that isn't built in or on the **Installed** tab, she sees a message ending in `installed in this project`.